**What the managed `0` does to existing Code Mode sessions**

`CLAUDE_CODE_EXPERIMENTAL_CODE_MODE` set to `0` in managed settings blocks Code Mode for an organization, but it doesn't interrupt sessions in progress. Code Mode is Claude Code's experimental feature in which Claude makes tool calls from JavaScript. Users who are in a Code Mode session remain in it until they exit or restart Claude Code. From then on, they start without Code Mode. They also can't resume their earlier Code Mode sessions for as long as the `0` is in place.